The sandbox of a session's environment in Claude Managed Agents (beta) does not wait for the first event before it is provisioned. Provisioning starts at the moment the session is created. That holds even for a session created without `initial_events`, which is registered but has no work to do yet. As a consequence, the agent's first tool call does not wait on the sandbox.